Two different resets are possible on an organization-owned plugin in a Claude Enterprise organization: dropping the setting the plugin holds for the whole organization, or dropping the one it holds for a single group. After the second, people in that group are covered by the organization-wide value or by another group's setting if they belong to one that has it. The Plugins API performs both through one endpoint, `DELETE /v1/organizations/plugins/{plugin_id}/installation_settings/{target}`, using a `write:plugins` key. The last path segment is `organization` for the first reset and the group's `rbac_group_` ID for the second.